"Please keep going" is what a nonprofit's grant-finding assistant sends automatically whenever Claude's turn ends unfinished. The developer wrote that nudge early on and has since let the server hold the conversation.

On a message thread (a Claude Messages API beta that stores the conversation briefly, header `message-threads-2026-08-12` on every request), the nudge should go. A response that ends in `pause_turn` is paused, and no new `user` message should be sent during the pause. Resume with a continue request that points at the paused response and has an empty message list:

```json
{
  "thread": {"type": "continue", "previous_message_id": "<paused response id>"},
  "messages": []
}
```

Threads are best-effort, so this request can return a 404. If it does, replay from the app's own copy: send the whole conversation, with `system` and `tools`, under `"thread": {"type": "create"}`, and include the paused response in `messages`.